**Anthropic support and cards missing from the Claude billing list**

Anthropic's support team handles two card removals for web-purchased Claude Pro, Max, and Ultra plans. One is a card used in the past that does not appear in the Settings > Billing list but remains stored with Anthropic's payment processor. The other is the only card on the account. In either case, the subscriber contacts support to get the card removed.